An application that already knows which memory it wants, and which memory store holds it, can read that single text document from the Claude API with one GET request. The path is `/v1/memory_stores/{memory_store_id}/memories/{memory_id}`, with both placeholders replaced by real IDs. This operation is called Retrieve a Memory, and it belongs to the beta part of the Claude API.